**Confirming which key a workspace received**

Because a request to attach a customer-managed encryption key (CMEK) can be refused, an administrator on Claude Platform will want to see the result. The Admin API response for the workspace, identified by its `wrkspc_` ID, includes the ID of the attached key. Check both IDs before sending the request, since attaching can't be undone. With the Python SDK, the response from `client.organization.workspaces.update()` exposes the key's ID as `workspace.external_key_id`.

```python
workspace = client.organization.workspaces.update(
    "<workspace-id>", external_key_id="ekey_<id>"
)
print(workspace.external_key_id)
```